Eight advisor tasks each have a skill of their own: setup (`/onboarding`), meeting preparation (`/pre-meeting`), meeting follow-up (`/post-meeting`), checking client-facing material (`/compliance`), handling a prospect's statements (`/prospect-intake`), reviewing drift and rebalancing (`/portfolio-rebalance-review`), alternative investments (`/alts-brief`) and estate and tax cross-checks (`/estate-and-tax-brief`). These eight make up the skill list of Claude for Financial Advisors, the plugin Anthropic publishes for Claude Cowork.